**Fetching session events from the shell with AWS credentials**

With an AWS access key ID, secret access key and session token in environment variables, curl can retrieve the events of a Claude Managed Agents session on Amazon Bedrock (beta). `--aws-sigv4` signs the request, `--user` supplies the key pair, and `x-amz-security-token` carries the session token. Two more headers set the version, `2026-10-21`, and the beta, `managed-agents-2026-04-01`. The call goes to the List Events endpoint:

```bash
curl https://bedrock.$AWS_REGION.amazonaws.com/anthropic/v1/sessions/$SESSION_ID/events \
    -H 'anthropic-version: 2026-10-21' \
    -H 'anthropic-beta: managed-agents-2026-04-01' \
    --aws-sigv4 "aws:amz:$AWS_REGION:bedrock" \
    --user "$AWS_ACCESS_KEY_ID:$AWS_SECRET_ACCESS_KEY" \
    -H "x-amz-security-token: $AWS_SESSION_TOKEN"
```